# Walkthrough: one streamed booking request on Claude Sonnet 5.6

A restaurant assistant streams Messages API responses from Claude Sonnet 5.6 and offers a strict tool named `reserve_table`. A strict tool has `strict: true`, which holds its calls to the tool's schema. The client runs the latest SDK version.

**The request goes out.** Claude Sonnet 5.6 doesn't support forced tool use, so the client sends `tool_choice: {"type": "auto"}`, and the prompt says to use `reserve_table` once the guest has given a date and party size. The request sets an effort level and leaves `max_tokens` room for thinking, because otherwise the response can stop ahead of the call.

**The stream goes quiet for 20 seconds.** Nothing is wrong. With strict tool use or structured outputs, Claude Sonnet 5.6 delivers output in bigger pieces, and as much as 30 seconds can separate two events. A 10-second idle timeout would have closed a working connection, so the team raised it.

**The stream ends in one of three ways.**

1. The call receives its `content_block_stop` event, and the stop reason is `tool_use`. The client books the table. Tool calls run under that stop reason and no other.
2. The model replies in text, for example to ask about the time. Under `auto` this is allowed, so the client has a path that shows the reply and books nothing.
3. The call begins, but `content_block_stop` never arrives, and the stream may close with an `error` event. The call is unfinished. The client neither runs it nor includes it in the next request.

The same assistant produces a nightly JSON summary with structured outputs. That job checks the stop reason first and accepts JSON only at `end_turn`. It also retries 429 and 529 errors, which can come back when the API compiles a JSON output schema.